**Why do Georgia, Colorado and Minnesota need a browser for scraping Medicaid manuals?**

The reason differs by state, according to the state Medicaid policy checklist in the fraud-detection skill of Anthropic's anthropics/healthcare repository. Georgia's GAMMIS portal keeps about 70 Part II manuals behind a category select and a per-row `__doPostBack` download, so there are no static URLs to request. Colorado's HCPF billing manuals are HTML pages, about 40 slugs, rather than PDFs, and the command-line tool curl gets 403 errors site-wide. Minnesota's MHCP Provider Manual is HTML-only, with about 55 sections and no PDFs, and a Radware bot manager blocks curl. The checklist labels Georgia and Colorado "browser-only" and points Minnesota to a browser as well.